An uncaught exception while a Claude connector lists its tools can leak its text, including any URL, to Claude or into the server's logs. A server that supports file transfers (an experimental MCP extension) prevents this by catching the exception and sending its own wording under error code `-32603`. Python code adds `from None` to the `raise`. The place to do this is the `tools/list` handler, named `listTools` in Anthropic's TypeScript sample and `list_tools` in the Python one. In TypeScript:

```ts
} catch (error) {
  throw new ProtocolError(-32603, "Listing tools failed.");
}
```